P4 (Low) is the lowest level in the P1–P4 priority framework of the ticket-triage skill in Anthropic's customer-support plugin. It covers minor inconveniences: cosmetic or UI issues that don't affect functionality, feature requests and enhancement ideas, general questions or how-to inquiries, and issues with simple, documented solutions. The SLA (service-level agreement) expectation that the skill attaches to P4 is a response within 2 business days and resolution at normal pace.